**Who emits tool spans in a Managed Agents self-hosted sandbox?**

*We run tools in our own sandbox. Should I expect API tracing to show them?*

Look to the SDK for those. In a Managed Agents self-hosted sandbox, your sandbox runs the tools, so the OpenTelemetry tool spans come from the Anthropic SDK instead of the API. The environment worker in the Python, TypeScript, and Go SDKs traces each tool that it runs and each request that it sends, grouped under one `anthropic.environment.work` span per work item. Set up SDK tracing in the process that runs the worker, and allow network traffic from the sandbox to your observability platform or OpenTelemetry Collector. SDK tracing lists Managed Agents on the Claude API, Claude Platform on AWS, and Claude Models on Google Cloud (Anthropic managed).